**Busy service or unavailable schema compilation**

Two temporary conditions on the Claude API share a status code. In one, demand across all users is high and the API is overloaded. In the other, a structured outputs request includes a JSON output schema that the API is unable to compile at the moment, and the advice is to retry later. Both can return HTTP 529, the status paired with `overloaded_error`.